When a script finds no record for your organization ID in Claude Desktop's migration status file, three explanations are possible. The user may not have signed in to the Claude Enterprise organization so far, Anthropic may have paused the migration, or a cause that makes nothing migrate may apply. Both the `organization` and `account` IDs are stored in lowercase. A record appears once a Claude account signs in to the organization within that operating system user account, and Claude Desktop 4.16336.0 and later put it under `imports` in `history-import-status.json`.